Discernment, the skill of judging what an AI returns, is not optional in AI research. Claude Academy's AI Fluency for Small Businesses course lists this among the key takeaways of its research lesson. The practice it asks for is concrete: pick out specific claims in the response, such as regulations, pricing data and deadlines, and flag them for verification against primary sources.